**OK, my VM finished the click and the typing that Claude requested. What does the reply look like, and which role sends it?**

Continue the conversation with a new `user` message. With the computer use toolset (`computer_toolset_20260801`) on the Messages API, that message contains one `tool_result` block for each `tool_use` block in Claude's response. The `tool_use_id` on a result matches the `id` of the call it answers. All of the turn's results go together in this one message:

```json
{
  "role": "user",
  "content": [
    {
      "type": "tool_result",
      "tool_use_id": "toolu_01HqCF3nJ4Vzr8sTkPZ2wxYA",
      "toolset_name": "computer",
      "content": [{ "type": "text", "text": "OK" }]
    },
    {
      "type": "tool_result",
      "tool_use_id": "toolu_01Ppr3sZ3TnE9m6VUu4RyH2K",
      "toolset_name": "computer",
      "content": [{ "type": "text", "text": "OK" }]
    }
  ]
}
```

Echo each call's `toolset_name` on its result, as shown, and then call the API again.